# Reading the Customize > Skills page

Each member of a Claude Team or Enterprise organization sees their skills in Customize > Skills. The page sorts skills by origin, and the origin determines how much control the member has over each one.

**Personal skills** are those the member created or uploaded. **Shared with you** collects skills that colleagues shared directly; these look grayed out until the member enables them. **Organization skills** covers two kinds: skills an owner provisioned and skills published to the organization. Members install these from the directory.

Because provisioned skills sit alongside other types, Claude marks owner-provisioned skills with a visual indicator. Clicking any skill on the page opens a preview of its contents and description, so a member can read what a skill does.

Comparing two skills shows why origin matters. Suppose a coworker sends a member a meeting-notes skill peer-to-peer. Any user can do that when sharing is enabled, and no owner approves it. The skill appears under **Shared with you**, and the member is free to disable it or delete it outright.

Now suppose an owner provisions a report-formatting skill. Owners alone can share this way, and they upload the skill directly with no separate approval stage. It appears in the skills list of everyone in the organization. The member can toggle it off for their own use but cannot delete it, because adding and removing organization-wide skills is reserved for owners. A member who looks for a way to delete a provisioned skill is therefore limited to disabling it or asking an owner.